**Q: Projects are listed as BAA-eligible for Claude Enterprise, so any project our members can open in the org is covered, correct?**

That reading is too broad. In Claude Enterprise, Projects are eligible under Anthropic's Business Associate Agreement (BAA) only in chat. Projects in other products are not covered, and that holds even when members of your organization can access them, so being able to open a project tells you nothing about its BAA status. Coverage for projects in chat also depends on the Primary Owner having activated HIPAA compliance in organization settings under "Data and privacy" and accepted the BAA, since standard Enterprise plans have no BAA coverage without that action.